**Troubleshooting: a route is denied on Claude Platform on AWS**

*Symptom.* A request to a public Claude API route is denied on Claude Platform on AWS, even though the principal holds `AnthropicFullAccess`, the managed policy that grants `aws-external-anthropic:*`.

*Likely cause.* Each route that the platform offers is mapped to an IAM action. A public route without such a mapping is unavailable on Claude Platform on AWS, and the gateway denies it.

*Check whether the call is an Admin API call.* Four groups of Admin API routes are available on this platform, and no others:

- workspace routes
- external key routes
- telemetry destination routes
- Usage and Cost Analytics API routes

A script that calls any other Admin API route is calling something the platform does not serve.

*If the route is available, check the action.* With a narrower custom policy, the denial may come from a missing grant. The two analytics routes have separate actions, for example. `GET /v1/organizations/analytics/usage` needs `ListAccountUsage`, and `GET /v1/organizations/analytics/cost` needs `ListAccountCost`. A policy naming only the first does not authorize the cost route. CloudTrail classifies calls to both as Data events.

*Alternatives to the API.* Some administration can be done in a console. Workspaces can be created, updated or archived in the AWS Console, and also in the Claude Console by someone with the Admin role. The Claude Console additionally supports registering and attaching encryption keys.